**Claude Code on Amazon Bedrock sat there for about a minute and then failed with `AWS default-chain credential resolve timed out`. What does that mean?**

A step in your AWS default credential provider chain stalled. Claude Code resolves that chain to fill its in-memory credential cache, and it gives the resolve 60 seconds. When time runs out, the request fails with the error you saw. One example cause is a `credential_process` helper that is waiting for input it has no way to receive, so check whether your chain includes one. If the delay is instead a legitimate interactive sign-in that takes longer than 60 seconds, raise the limit with `CLAUDE_CODE_AWS_CHAIN_RESOLVE_TIMEOUT_MS`, which takes milliseconds.